**The auto-mode classifier in Claude Code 2.1.154**

The auto-mode classifier, the Claude Code component that evaluates actions in auto mode, was improved in version 2.1.154. The changelog reported better detection of data exfiltration, particularly bulk transfers of repository contents. Auto mode also changed in VS Code with that release: it no longer required the bypass-permissions setting in order to appear in the mode picker.